Enterprise-managed authorization in Claude includes an option for admins to require that a Model Context Protocol (MCP) connector only ever connects through the organization's identity provider (IdP). Anthropic says this requirement keeps work and personal use cleanly separated. It also prevents someone from accidentally linking a personal account to a work tool.